**Q: We're a three-person startup with no Anthropic verification of any kind. Are we missing out on something by not having Claude Mythos 5.2?**

You can't call Claude Mythos 5.2 without verification, since it is limited to organizations verified through one of Anthropic's verification programs. The model itself isn't a separate tier, though. Claude Fable 5.2 is the same model, and the two match on specifications and on price: a 1M-token context window, 128K max output tokens, adaptive thinking that is always on, and $8 per million input tokens with $40 per million output tokens. For an unverified team, Claude Fable 5.2 is the name to look at. If your use case is covered by a verification program, you can apply to it for Mythos access.